**`aws configure export-credentials --format env`**

`aws configure export-credentials --format env`, wrapped in `eval`, sets the AWS credential environment variables in your shell from your AWS CLI configuration.

```bash
eval "$(aws configure export-credentials --format env)"
```

Run it ahead of a cURL request to Claude on Amazon Bedrock's `bedrock-runtime` endpoint. The cURL command then refers to `$AWS_ACCESS_KEY_ID` and `$AWS_SECRET_ACCESS_KEY` in its `-u` option and to `$AWS_SESSION_TOKEN` in the `x-amz-security-token` header when signing the request.